The PicPay plugin on the Claude marketplace lists five tools that fall outside its card, Pix and Open Finance groups:

```
balance_account_get
statements_list
bills_slips_list
investments_list
piggy_list
```

By name, they relate to account balance, statements, bill slips, investments and piggy banks. With the five card tools, three Pix tools and four Open Finance tools, they bring the plugin's total to 17.